A list of at-risk items with owners and health status, a set of structured intake items parsed from a meeting note, and a slide deck built from filtered portfolio items are three sample results. The first answers the search "Show me all initiatives that are at risk." The second follows a request to create intake from a note. The third comes from an agentic workflow that filters by quarter (Q2 2026) and team (Platform), then hands off to generate the presentation. All three are the examples shown in the Claude marketplace listing for the Dragonboat plugin.